**Q: I'm new to the Model Context Protocol and keep seeing "extensions" mentioned. Are they part of the spec that I have to implement?**

No. MCP (Model Context Protocol) extensions are optional additions to the specification. They define capabilities that go beyond the core protocol.

Extensions exist for functionality that may be one of three kinds:

- **Modular**: a distinct feature, such as authentication.
- **Specialized**: logic for a narrower audience, such as a particular industry.
- **Experimental**: a feature being incubated for potential inclusion in the core protocol.

When you meet a capability described as an MCP extension, read it as something layered on top of the core specification.